A head of product is frustrated that his developers spend their days on urgent repairs and never get to the roadmap. Doppel, which stops phishing and other social engineering attacks, describes a shift away from that pattern in Anthropic's case study. Its engineers now spend less time firefighting and more time on new products. Natasha Mohanty, SVP of Engineering at Doppel, put it this way: "Instead of patching one miss at a time, they're building the systems that patch themselves." She is describing the self-healing approach behind Doppel's email detection. A signal such as a customer correcting a verdict starts a loop in which Claude triages the problem and, for gaps in threat understanding, proposes a detection change. Changes that pass validation and evals go to a person for final sign-off.